A printmaker new to generative art asks whether clicking through to a different version means he is looking at a different artwork altogether. Anthropic's algorithmic-art skill, part of the anthropics/skills repository, answers with a comparison from his own craft: exploring variations is "like creating a series of prints from the same plate". The algorithm corresponds to the plate and stays consistent. What changes is the seed, the number behind the piece's randomness, and each seed reveals different facets of the algorithm's potential. Because the HTML artifact that Claude builds is interactive, the skill expects users to discover their own favorites by exploring the seed space. For the printmaker, that means using the prev, next and random buttons to move among seeds until particular results stand out to him.